Processing Zoom webhooks on AWS Lambda is one of the scenarios that the Zoom plugin's `rivet-sdk` skill lists for Zoom Rivet, the server-side JavaScript and TypeScript framework for Zoom integrations. The skill's description also names Lambda receiver patterns among the things it is used for. According to the skill, such a webhook processor can be built with Rivet's `AwsLambdaReceiver`.